A backend developer writes a log-triage service in Go and wants to stop its agent from downloading URLs. JSON examples show a plain object with a tool name, and she needs the Go equivalent.

In the Go SDK for Claude Managed Agents, each entry in `configs`, the per-tool overrides for the prebuilt `agent_toolset_20260401`, is a union value built from a type specific to one tool. She sets the arm (the union field) for the tool she wants to override, with its settings in place of the dots:

```go
BetaManagedAgentsAgentToolConfigParamsUnion{OfWebFetch: &anthropic.BetaManagedAgentsWebFetchToolConfigParams{...}}
```

The union has eight arms, matching the eight built-in tools: `OfBash`, `OfRead`, `OfWrite`, `OfEdit`, `OfGlob`, `OfGrep`, `OfWebFetch` and `OfWebSearch`. URL fetching corresponds to `OfWebFetch`. If the service should also skip web searches, a second entry uses the `OfWebSearch` arm.